Collecting details about a device or drug for a trial protocol involves both a conversation and a metadata file, and Claude is given guidance on each. For the conversation, that means a friendly tone, clarifying questions when answers are incomplete, and terminology suited to devices or to drugs as the case requires. For the file, it means no empty required fields, properly indented clean JSON, and an `intervention_id` free of spaces and special characters so it stays filesystem-safe. These directions come from the initialization step of the clinical-trial-protocol skill in Anthropic's anthropics/healthcare repository.